**Masking JWT and AWS credentials in the sandbox**

Masking credentials in the sandbox gained new controls in release 0.3.224 of the Claude Agent SDK for TypeScript, all of them in `Settings`. For re-signing with AWS SigV4, the fields are `awsPairs` and `sigv4`. For JWT values, the setting is `decode: 'jwt'` in combination with `maskClaims`. On `envVars`, the release introduced the pair `extract` and `onExtractNoMatch`.